# Troubleshooting: Message Batch Code That Won't Build (Claude API Rust SDK)

Three setup mistakes are worth checking when Rust code for the Claude Message Batches API fails to compile.

## The params have the wrong type

If you built a `MessageCreateParams` and handed it to a batch entry, change the type. Each request in a batch takes a `BatchCreateRequestParams`:

```rust
let params = BatchCreateRequestParams::builder()
    .model("claude-opus-5-6")
    .messages([MessageParam::user("Summarize Hamlet")])
    .max_tokens(16000)
    .build();
```

## An import points to the wrong module

Two paths are involved. `BatchCreateRequest`, `BatchCreateRequestParams`, `MessageBatchProcessingStatus` and `MessageBatchResult` all come from the `batches` submodule. `StopReason` comes from its parent, so it needs a separate line:

```rust
use anthropic::types::messages::StopReason;
use anthropic::types::messages::batches::{
    BatchCreateRequest, BatchCreateRequestParams, MessageBatchProcessingStatus, MessageBatchResult,
};
```

## The wait loop can't use `tokio::time::sleep`

Polling means asking for the batch's status repeatedly, with a pause between requests. The pause uses `tokio::time::sleep`, which depends on tokio's `time` feature. Enable it from the project directory:

```
cargo add tokio --features time
```

With the feature enabled, the loop below sleeps for 60 seconds, fetches the batch again, and exits when the status is `Ended`. Here `batches` is `client.messages().batches()`, and `batch` must be declared with `let mut`, because the loop reassigns it.

```rust
while batch.processing_status != MessageBatchProcessingStatus::Ended {
    tokio::time::sleep(std::time::Duration::from_secs(60)).await;
    batch = batches.retrieve(&batch.id).await?;
}
```